When an operator keeps Claude apps gateway policies on `cli` and accepts that the Code tab in Claude Desktop isn't getting those settings, the related startup warning can be quieted with one line placed next to `cli`:

```yaml
- match: {}
  cli:
    permissions: { deny: ["WebFetch"] }
  serve_to_desktop: false
```

Silencing it doesn't extend coverage; for that, move to `code` after users' machines satisfy its conditions. The warning in question is the one that mentions `serve_to_desktop`.